Before a planning session, Marguerite, who leads product at a property-management firm, wants to gather whatever information will be needed to design a link between Claude and the firm's maintenance system.

Phase 1 of `build-mcp-server`, the entry skill in Anthropic's mcp-server-dev plugin for building Model Context Protocol (MCP) servers, gives her the list. It asks five questions. What does the server connect to? Who will use it? How many distinct actions does it expose? Does a tool need mid-call user input or rich display? What auth does the upstream service use?

The answers drive the design. The deployment model recommended in Phase 2 is based on them, and the number of actions determines the tool-design pattern. If Marguerite's team puts all five answers in its opening message, the skill tells Claude to acknowledge that and go straight to a recommendation.